Starting a new Claude Code session and resuming an earlier one both cause a single initial run of the script that fills the custom bar at the bottom of the screen. Later runs come from update triggers, which are events like a permission mode change or a Vim mode toggle. The script that follows this schedule is the status line script, named by `command` in the `statusLine` settings.